**My main Claude Code conversation was short, yet usage was high. I did use some subagents and a dynamic workflow, but I figured those were bundled into the main thread.**

They aren't bundled. Every subagent sends requests of its own on top of the main conversation's, and so does every agent that a dynamic workflow spawns. Teammates in an agent team do the same: each one sends its own requests while it works.

A brief main conversation can therefore sit on top of a lot of additional traffic. To see how much of your usage came from subagents, look at the attribution breakdown, which shows the subagent share.